**Q: My app shows Claude's AskUserQuestion prompts in a custom UI. Sometimes users close the dialog or just type a reply in the chat. How do I report that through the Claude Agent SDK for TypeScript?**

Use the `unanswered` annotation. Version 0.3.312 added it to the per-question `annotations` of AskUserQuestion answers. It takes one of three values: `skipped`, `replied_in_chat` or `dismissed`. A closed dialog fits `dismissed`, and a reply typed in the chat fits `replied_in_chat`. Because the annotations are per question, each question carries its own value.

Check for support first. A host should send `unanswered` only when `system/init` lists the `ask_user_question_unanswered_v1` capability. If that capability is missing, leave the field out of the answer.